Porting a genealogy tool from PHP to Java, a developer notices one difference. In the old code a person's maiden name could be left out of the extracted record. In the new code the generated schema lists it as mandatory, even though the developer annotated it as not required.

Both versions use structured outputs, where Claude's JSON reply follows a schema derived from a class, but the two Claude SDKs treat required fields differently. The PHP SDK makes a nullable property optional and requires the rest:

```php
public string $surname;
public ?string $maidenName;
```

The Java SDK marks every property of a class-derived schema as required, and ignores the `false` here:

```java
@JsonProperty(required = false)
public String maidenName;
```

In Java, plan for the field to be present every time. A `@JsonPropertyDescription` on it can state what to write when no maiden name is known, for example "The maiden name, or 'unknown'."